A junior associate is handed a vague assignment by a partner walking past his desk: find out what the client still lacks to win its fraud count. He has Anthropic's litigation-legal plugin, from the GitHub repository anthropics/claude-for-legal, and is unsure which of its skills fits.

The `claim-chart` skill is written for this request. Its description says to use it when a user asks "what are we missing to prove [claim]", which is nearly the partner's wording. The same description lists other names that lawyers use for this work:

- a claim chart
- an element chart
- a proof chart
- an infringement or invalidity contention
- an element-by-element mapping

Whichever phrase the associate uses, the product is a chart that breaks a claim into its elements, pin-cites every cell, and treats the detection of gaps as the priority output.